**`mcp.run` with the Streamable HTTP transport**

`mcp.run(transport="streamable-http", port=3000)` starts a Model Context Protocol (MCP) Python SDK server over Streamable HTTP on port 3000. In the example OAuth-protected server, `mcp` is the `MCPServer` instance, clients connect to `http://localhost:3000/mcp`, and the call sits at the end of `server.py`:

```python
if __name__ == "__main__":
    mcp.run(transport="streamable-http", port=3000)
```

Launch it from a shell:

```bash
python server.py
```

The server fetches the authorization server's metadata at startup and exits if it can't be reached.